`options with { ... }`, a C# `with` expression, constructs the modified options passed back from `WithOptions` in the Anthropic C# SDK. Below it overrides `BaseUrl` and `Timeout` (a `TimeSpan`) for a Claude API call, where `client` is an `AnthropicClient` and `parameters` is a `MessageCreateParams`:

```csharp
var message = await client
    .WithOptions(options =>
        options with
        {
            BaseUrl = "https://example.com",
            Timeout = TimeSpan.FromSeconds(42),
        }
    )
    .Messages.Create(parameters);
```

The original `client` is not affected by the override.